# Decision guide: which model setting fits the goal in Claude Desktop on 3P

Administrators of Claude Desktop on third-party (3P) control the model picker with the keys under **Models** in the in-app configuration window. The central key is `inferenceModels`, the list of offered models, whose first entry is the default model.

**"Users shouldn't pick an effort level above high."** Use `maxEffort`, which is set model by model inside an object entry:

```json
{ "name": "claude-opus-5", "maxEffort": "high" }
```

When the `claude-sonnet-5` and `claude-opus-5` entries both have this value, the **Effort** control offers low, medium, and high for each.

**"Each new conversation should begin the same way."** Set the top-level `alwaysStartWithDefaultModel` to `true`. All new conversations and sessions then open on the default model at its default effort level, which the top-level `defaultModelEffort` sets.

**"Work should stay in one region."** The tool for this is the list itself: include only model IDs for that region. Claude Desktop 20.10192.0 or later switches models without asking, and the two switches differ. After an overload, work moves only to an ID with the same region or route parts, such as `eu.anthropic.`, unless it ran on a `global.anthropic.` model, which can move to any listed ID. After a model leaves the list, matching parts are only preferred, and an ID that matches the first entry's parts also qualifies.

**"The settings must reach devices on several platforms."** Plain JSON is right for a bootstrap server response and for the Linux managed file. A macOS profile or the Windows registry holds the same values in another encoding, which the Claude Desktop documentation explains under Value types.